**Troubleshooting: a Managed Agents session is paused on a tool call**

*Symptom.* A Claude Managed Agents session stops making progress after the agent calls a tool. The event stream shows `session.status_idle` with `stop_reason.type: requires_action`.

*Cause.* This is how the `always_ask` permission policy behaves: the session waits until you send a `user.tool_confirmation` event. You may see it without having configured any policy, because `always_ask` is the default for MCP toolsets (`mcp_toolset` entries, which give access to an MCP server's tools). The `auto` policy can cause a pause too. Under `auto` the server evaluates each call from the tool, its input and the session content so far, and pausing for approval is one of three results, alongside running and denying.

*Fix.* Find the event that triggered the pause, which is an `agent.tool_use`, `agent.mcp_tool_use` or `agent.custom_tool_use` event. Put its event ID in `tool_use_id`:

```json
{ "type": "user.tool_confirmation", "tool_use_id": "sevt_abc123", "result": "allow" }
```

Check the prefix. The value must be the `sevt_...` event ID and not a `toolu_` ID. If more than one call is waiting, a single `events` request can carry several confirmations.

*Before changing the policy.* Switching an `mcp_toolset` to `auto` reduces approvals, but it lets calls reach a third-party service without anyone reviewing them. Leave that toolset on `always_ask` unless fewer approvals are what you specifically want.